**Q: Am I right that the Expensify plugin for Claude only handles expenses and receipts?**

No, it covers more than those two. The Expensify listing in the Claude marketplace offers the Expensify MCP server, which connects Claude directly to an Expensify account. According to that listing, once the server is connected you can ask questions from Claude about nine subjects: expenses, reports, reimbursements, receipts, trips, chats, tasks, invoices, and spending trends. A question about an invoice, a trip or a reimbursement is therefore within the stated range, and so is a question about how spending is trending. The condition is that the connection to your Expensify account has been made first.